**I'd rather not click through settings every month. Can our own systems handle Claude project tags and spend reporting?**

Yes. Claude Enterprise organizations have two APIs for this. The Admin API sets project tags, the codes such as a charge code or client-matter number that you attach to projects. The Analytics API's usage and cost reports pull spend grouped by those tags. Both APIs are in beta, so paths and names may change, and an integration may need updating when they do. To get credentials, ask your Primary Owner: that is the role that creates API keys, in Organization settings > Organization > API.